`tool_reference` objects are the entries of an `"only"` or `"except"` filter in `url_sources`, the parameter that limits URL origins for the Claude API's web fetch tool. Every `name` has to match a tool in the request's `tools` array, or the request fails with an error. `client_tool_results` filters must name client tools, and `server_tool_results` filters must name server tools. A tool added later counts as an origin under `"except"` but not under `"only"`.

```json
{ "type": "tool_reference", "name": "run_code" }
```